# Recovering a moved file that another account owns in Claude Code

To get at a file that Claude Code moved after failing to read it, look in the error text for the path that follows `It moved the file to`, and read that path with `sudo`. The moved file is not kept for good: a cleanup called the retention sweep will delete it, so save the parts you want somewhere else first. The error that sends you through these steps is `Claude Code couldn't read <path>, which another account owns`.